Marcus, a site reliability engineer, has inherited a scheduled error-triage agent and wants to know where its known pitfalls are written down before something breaks. His agent comes from the Sentry triage quickstart for Claude Managed Agents (`managed-agents/sentry` in `anthropics/claude-quickstarts`), and the file to read is `./skill.md`. It holds the setup checklist, a debugging table and these gotchas:

- the vault, which stores the Sentry credential, always sends `Authorization: Bearer`
- `allow_mcp_servers` versus `allowed_hosts`
- archive-to-reauthorize
- a deployment pins an agent version
- DST (daylight saving time) cron semantics
- auto-pause

The quickstart's `CLAUDE.md` tells Claude to read `./skill.md` and walk the user through its checklist in order whenever the user asks to set up or debug the quickstart, so Marcus and Claude work from the same list.